The `report-data` script element is the place in the session-report template where usage data goes. Anthropic's session-report skill for Claude Code tells Claude to replace the contents of this element with the full JSON produced by the analyzer, `analyze-sessions.mjs`:

```html
<script id="report-data" type="application/json">
```

The page's JavaScript then renders the hero total, all tables, bars and drill-downs from that blob automatically.